Henrik writes the backend for a ticketing system's MCP server. He has to cut off subscribers in two cases: one event type is being deleted, and another had a payload field retyped under the same name. His draft sends a free-text message for both, which client code cannot act on.

The MCP Events extension (SEP-3415, Final, created 2026-10-05) assigns a distinct termination `error` to each case. For the removed event type, the error is `NotFound` with this `data`:

```json
{"kind": "event"}
```

For the type whose schema was changed in place, the error is `Unsupported`, and `feature` names the schema concerned, either `"payloadSchema"` or `"inputSchema"`. Henrik's retyped payload field calls for this `data`:

```json
{"feature": "payloadSchema", "reason": "schema_changed"}
```

These errors accompany the termination signal, which is `notifications/events/terminated` on push streams and a `terminated` envelope for webhook subscriptions.